A home-renovation estimator lets people correct measurements mid-chat. When a user says the kitchen is 14 feet wide rather than 12, the backend quietly rewrites the original message in the stored conversation, then resends everything, including the model's reasoning from previous replies. On Claude Opus 5.6, calls made after a correction start returning 400 errors.

The history rule for Claude Opus 5.6 explains this. When a Messages API request sends thinking blocks back (the `thinking` content blocks from earlier responses), the earlier turns must stay unchanged, and editing them can produce a 400 error. The rule holds whichever model the code was written for.

The estimator should stop overwriting the old message, resend prior turns as they were, and let the corrected width appear as the newest user turn in `messages`.